Look first, save second, delete last: that order matters when Terraform takes a Slack channel out of Claude Tag, because the removal is permanent. Looking means opening the channel in claude.ai, since configuration that Terraform doesn't show gets deleted too. Saving means exporting the transcripts you have to retain. Deleting means taking the `anthropic_beta_claude_tag_slack_channel` block out of the configuration and then running `terraform apply` for the second time, the first run having disabled deletion protection. Claude Tag's API is in beta, for Claude Enterprise organizations only.